**I assumed the Sumo Logic plugin for Claude Code only does log searches. Am I right, or does it cover more?**

It covers more than logs. According to its listing in the Claude plugin marketplace, the Sumo Logic plugin handles five kinds of work from Claude Code: investigating logs, analyzing incidents, checking alerts, reviewing security insights and managing dashboards. All five go through the Sumo Logic MCP server, which the plugin uses to do this work. Log investigation is therefore one item on the list, alongside incident analysis, alert checks, security insight review and dashboard management. The plugin, listed under the identifier `sumologic-mcp`, is marked "Anthropic verified" in the marketplace.